A sailing passage planner lets skippers refine a route over many messages, and the developer offers a dropdown of Claude models. For a tooltip, the developer needs to know which choices carry reasoning from earlier exchanges forward.

On the Claude API this is each model's default for thinking blocks that are sent back. These models keep thinking from all earlier turns:

- Claude Fable 5.2, 5.1 and 5
- Claude Mythos 5.2, 5.1, 5 and Claude Mythos Preview
- Claude Opus 5.6, 5.5, 5, 4.8, 4.7, 4.6 and 4.5
- Claude Sonnet 5.6, 5.5, 5 and 4.6
- Claude Haiku 5.5

With any of them, the planner returns the blocks and removes nothing. The kept thinking allows cache hits across the conversation, takes up context window space and is billed as input. Thinking block clearing can override the default.